**We're replacing our default Sonnet with a newer Sonnet in Claude Desktop on 3P. I've been told this wipes every user's model selection, including our Opus fans. True?**

No. In Claude Desktop on third-party (3P) 20.12914.0 or later, putting a new model first in `inferenceModels` replaces users' earlier choices once, but there are exceptions. When the new default belongs to the same family as the earlier one, as with one Sonnet model succeeding another, users who picked an Opus or Haiku model keep their pick.

Region and gateway route form a second exception. Someone who chose a model in another region or on another gateway route keeps it. For example, a user on an `eu.anthropic.` model stays on it when a `global.anthropic.` model becomes the default.